**I found two articles that each call Claude Sonnet 3.5 Anthropic's "most intelligent model yet," one from summer 2024 and one from fall. Which marks the launch?**

The summer one. Claude Sonnet 3.5 launched on June 20, 2024, and Anthropic described it then as its most intelligent model yet. That launch covered three platforms: the Claude API, Amazon Bedrock, and Vertex AI. The fall article most likely concerns October 22, 2024, when Anthropic announced an upgraded Claude Sonnet 3.5 on the Claude API and used the same phrase again. In both cases the phrase described the model's standing at the time of the 2024 announcement, so read it together with its date.